**Q: My observability vendor wants a long bearer token plus several custom headers. What will a Claude telemetry destination accept?**

A telemetry destination, which tells the Claude API where to send OpenTelemetry spans and how to authenticate, has four header limits:

| Limit | Maximum |
| --- | --- |
| Request headers per destination | 20 |
| One header name | 128 bytes |
| One header value | 4,096 bytes |
| All names and values combined | 16,384 bytes |

The bearer token's header value must fit in 4,096 bytes. Watch the combined cap as well: four values at the full 4,096 bytes already total 16,384, leaving no room for their names.